**Questions and answers on how math-olympiad attacks a proof**

*Why does the verifier not get the solver's reasoning?*
The math-olympiad skill, part of a plugin in anthropics/claude-plugins-official, holds that the thinking trace pushes a verifier toward agreement. A long chain of reasoning looks like supporting evidence even when the conclusion is wrong. The skill's third step, "Clean the solution", removes it, and the skill describes that step as "context isolation — the #1 lever".

*How can a proof be suspect for proving too much?*
Verifier pattern #4 specializes the theorem to a famous object such as ζ or quadratic reciprocity. If the specialization proves something open about that object, the skill treats it as the sign of a gap.

*How is a circular argument detected?*
Pattern #18 takes the proof's own intermediate identities and substitutes them into any "remaining gap". When the substitution gives back the original claim, the argument is tautological.

*What if the proof cites a known theorem?*
Under pattern #5 the verifier re-checks that theorem's hypotheses from scratch, and it does so for every theorem invoked. The skill's example is that "continuous on [0,1]" and "continuous on ℝ" are different conditions.

*What check applies to infinite sums?*
Pattern #6 concerns any infinite sum that is called "bounded" on the strength of a regularized value. The verifier inspects the boundary, because the sum diverges if there is a pole there.

*Are these all of the patterns?*
They are among the key ones. The full list is in `references/verifier_patterns.md`.